A finance analyst named Tobiah is preparing a quarterly summary and needs only the Claude projects started between April and June, plus a second list of projects that changed in the last week. His first script downloaded everything and discarded most of it.

The Compliance API's List projects endpoint, `GET /v1/compliance/apps/projects`, can narrow results by time on the server. It takes two optional query objects: `created_at` for when a project was created and `updated_at` for when it was last updated. Each object accepts four bounds:

- `gt`: after this time
- `gte`: at or after this time
- `lt`: before this time
- `lte`: at or before this time

Values are RFC 3339 date-time strings. For the quarter, Tobiah sets `created_at.gte` to `2025-04-01T00:00:00Z` and `created_at.lt` to `2025-07-01T00:00:00Z`. For recent changes he uses `updated_at.gte`.